A solutions consultant inherits a client from a teammate who has moved to another region. Before changing anything in the client's shared Valuecase room, he wants to see how it is laid out and what it contains.

The Valuecase App connects Claude to a Valuecase workspace, where digital sales rooms and onboarding spaces are managed. Its Claude marketplace listing names six tools for retrieving a space's structure and details:

- `get_space_summary`
- `get_space_content_tree`
- `get_content_outline`
- `get_block`
- `get_block_types`
- `get_visibility_options`

For an overview of the inherited space, the names that fit are `get_space_summary`, `get_space_content_tree` and `get_content_outline`. For closer detail, `get_block` and `get_block_types` concern blocks, and `get_visibility_options` concerns visibility options. The consultant reaches them by adding the Valuecase App to Claude and asking about the space in conversation.